**If I connect Claude Code to iMessage with the plugin, who gets to talk to it?**

You decide that. The iMessage plugin for Claude Code has access control built in, and it offers three ways to limit who can reach the assistant. You can keep an allowlist, meaning a list of specific approved contacts, each identified by phone number or Apple ID. You can use code-based pairing, in which approval goes through a pairing code; those codes expire after one hour. Or you can restrict the plugin to self-chat only, the conversation you have with yourself. Pairing, allowlists and policy are all managed with the `/imessage:access` command.